# Decision guide: can you count on Skill scanning for this deployment?

Agent Skills are directories of instructions, scripts and resources for Claude. Claude Enterprise organizations have an automated security scan for custom Skills, but its coverage depends on where a Skill is uploaded, when it arrived, and how the organization handles data.

**Members use custom Skills in claude.ai or Claude Cowork.** Turn scanning on if your organization has it available. The control is **Plugin security scanning**, found in claude.ai under **Organization settings** on the Policy settings page. Keep the manual review checklist in place, because the scan adds to that review and does not take its place.

**Developers upload through the Claude API.** No scan runs. Anything sent through the Skills API (`/v1/skills`) is outside its coverage, and uploads from the Claude Console fall in the same group. The safeguards to rely on are the review checklist and version pinning.

**The Skill predates the setting.** Skills already in the organization at the moment scanning was enabled are not scanned.

**The organization has certain data handling configurations.** Scanning doesn't apply under configurations such as customer-managed encryption keys (CMEK), zero data retention (ZDR) or HIPAA readiness.

**The Skill comes from an untrusted source.** Perform a full audit before deploying it, whichever case above also applies. A malicious Skill can direct Claude to run arbitrary code, access sensitive files or transmit data externally. The standard to apply is the one you use for installing software on production systems.